Storage limits in the Claude Files API come as two numbers. The maximum file size is 500 MB, applied to every file individually. The total storage allowance is 1 TB, counted for the organization. A 600 MB dataset is over the per-file cap even when the organization has stored almost nothing else, while many smaller files can each pass the first limit and still add up toward the second.